Claude for Manufacturing version 1.0.3, an Anthropic plugin for plant work, contains 17 skills and 11 contracts. The skills divide into 12 atomic skills and 5 chains; one example of a chain is Chain 3, the morning plant pulse. The contracts cover the handoffs between skills, along with the records that the dashboards and the plant setup keep.